**I'm new to this API. What do I actually put in the JSON when I add a service account to a workspace?**

Two fields go in the body of Add Workspace To Service Account, a beta organization method of the Claude API (`POST /v1/organizations/service_accounts/{service_account_id}/workspaces`):

- `workspace_id` is a string holding the tagged ID of the workspace that the service account should join. Tagged workspace IDs look like `wrkspc_...`.
- `workspace_role` is the role the service account receives in that workspace: `workspace_admin`, `workspace_developer`, `workspace_restricted_developer` or `workspace_user`.

```json
{
  "workspace_id": "workspace_id",
  "workspace_role": "workspace_developer"
}
```

Swap the placeholder `workspace_id` value for your real ID. The service account's own ID isn't a body parameter; it belongs in the URL path.